**No video frames, or callbacks that lag, in a Zoom Windows SDK app**

Delayed callbacks in a Zoom Windows SDK app call for making sure Windows messages are processed often enough, since those messages are how the SDK delivers callbacks. A complete absence of video frames calls for inspecting how the main application loop handles messages. Both remedies are listed among the related issues in the Windows message loop guide of the Zoom plugin's meeting-sdk skill, found in the anthropics/knowledge-work-plugins repository.